`session.status_terminated` is one exit for a Python loop that follows workflow runs (executions of agent-written multi-agent programs) in Claude Managed Agents (beta). The other normal exit is `session.status_idle` with `end_turn` while no run is open. The loop continues on `requires_action`, and on `end_turn` with a run open. Remaining reasons, such as `budget_reached`, `retries_exhausted` or `refusal`, need your own handling. The default branch below exits on `retries_exhausted` even if the server is about to start a new turn by itself. `open_runs` holds the runs not yet ended.

```python
for event in stream:
    match event.type:
        case "session.status_idle":
            match event.stop_reason.type:
                case "end_turn":
                    if not open_runs:
                        break
                case "requires_action":
                    pass
                case _:
                    print(f"Session idle: {event.stop_reason.type}")
                    break
        case "session.status_terminated":
            break
```